The deployment script for a weather-modelling group's agent has one step left: launch the process that picks up the agent's work and executes it on the group's own compute cluster. The engineer planned to call `ant beta:worker` and be finished. The group uses Claude Models on Google Cloud (Anthropic managed).

Running the sandbox on your own machines is the self-hosted sandboxes feature, which is in beta on this platform, and the process in question is its worker. Here the ready-made routes are closed: `ant beta:worker` isn't supported, and the SDK worker helpers aren't either.

The group has to write its own worker against the Environments Work endpoints, so the plan needs development time for it. That worker authenticates with Google Cloud credentials, not an environment key, and its sessions can't use memory stores.